A founder who handles her own sales repositioned her startup recently. She suspects the record of her company in Common Room is thin and still describes the old business, and she worries that outreach drafts will repeat it.

The Common Room plugin in Anthropic's knowledge-work-plugins repository covers this case in its my-company-context.md reference. When Common Room data on the user's company is sparse or looks stale, Claude is told to search the web for the company's customer case studies, product pages and marketing materials. The reference explains that this fills gaps with fresh positioning context that Common Room firmographics, its descriptive company data, don't capture alone. Web search is the third gathering step, after fetching the `Me` object and looking up the company as an Organization.